Nadia has a client meeting on Thursday and a finished comparison of several companies in one sector, worked out with Claude. Normally she would spend an evening building the deck slide by slide.

The Create phase of Claude's competitive analysis workflow turns the comparative analysis into a presentation. She lists the slides she wants:

```
Create a PowerPoint presentation with 6 slides: title slide, market overview with sector growth, comparative metrics table ranking all the companies, growth trajectory charts showing quarterly revenue trends, valuation comparison with P/E and PEG ratios, and investment recommendation slide highlighting the most attractive opportunity.
```

This request follows the retrieval and analysis steps, where the peer metrics, quarterly revenue and PEG ratios were gathered and calculated. The presentation is suitable for investment committee discussions or client meetings like Nadia's.